**What do I actually type to get Claude to research my competitors from lost deals?**

Name the deal type, the time window, the competitors and the outside sources. With your CRM connected to Claude, a prompt like this covers the research:

```
Pull the closed-lost deals in our CRM from the last 6 months where DataGuard, BackupPro, or SecureVault appear in the competitor field. Read the deal notes for each competitor and tell me what patterns you see for each one. Search the web for their websites, G2 reviews, and recent positioning to find additional information.
```

Swap in your own competitor names and period. The first two sentences get Claude to extract per-competitor patterns from deals you lost, and the last one adds public information to the battlecards (sales reference sheets, one per competitor) that you can then ask Claude to build.